**How do I get everyone's Claude Code to log in through our self-hosted gateway?**

*We deployed a Claude apps gateway. What do I push to laptops so developers don't have to type the address?*

Put three keys in the per-OS managed settings file, deployed through MDM or placed directly on disk:

```json
{
  "forceLoginMethod": "gateway",
  "forceLoginGatewayUrl": "https://claude-gateway.internal.example.com",
  "parentSettingsBehavior": "merge"
}
```

Replace the URL with your gateway's address. `forceLoginMethod` and `forceLoginGatewayUrl` make `/login` open directly on the **Cloud gateway** screen with the URL filled in, and the developer presses Enter to connect. The third key lets Claude Desktop deliver the gateway's egress allowlist to the Claude Code sessions it launches. Developers still see the TLS fingerprint prompt on first connect, so these keys don't skip that trust step.